**A pre-tool remark printed under my thinking label**

*My console tags each block by type. Usually the brief comment that `claude-opus-5-6` makes before calling a tool appears as `[text]`, but one appeared as `[thinking]`. Is my tagging wrong?*

Your tagging can be correct in both cases. In a Claude API tool loop with adaptive thinking, a short note ahead of a call, such as "I'll start with the product record.", prints as a `text` block. The exception is a note that is a progress update, which prints as thinking. Handle both block types so that you see the note either way. In Python:

```python
match block.type:
    case "thinking" if block.thinking:
        print(f"[thinking] {block.thinking}")
    case "text":
        print(f"[text] {block.text}")
```